Before shipping a Mac and iPhone app that rewrites knitting patterns for different sizes, Siobhan asks how much of Claude Platform an installed copy could touch if it calls Claude straight from the device. The app needs only to send prompts and count tokens.

App Attest is the Claude API authentication method for iOS and macOS apps. After Siobhan registers her app, it authenticates with a short-lived access token, and there is no key to create, copy or rotate. The token's reach is Messages and token counting, inside one workspace of her organization.

That matches both of her needs. If she later plans a feature around another API, she should keep in mind that Messages and token counting are what an App Attest token covers.